**Which model and runtime power the re:Invent 2025 coding agent**

`us.anthropic.claude-opus-4-6-v1`, accessed via Amazon Bedrock, is the model that the autonomous coding agent built for the AWS re:Invent 2025 demo uses. Around it sits an orchestration layer in Python 3.12 that uses `claude-agent-sdk` and `bedrock-agentcore`, and the container runs on Graviton ARM64 in AWS Bedrock AgentCore. Together these pieces are part of the harness (the system that runs the agent) in anthropics/riv2025-long-horizon-coding-agent-demo.